After turning on prompt caching for a product catalog chatbot, a developer sees the "context used" gauge on his dashboard fall sharply. The catalog is still in every request, so the drop looks wrong. His gauge reads only `input_tokens`.

With prompt caching on the Claude API, the input count in the response's `usage` field is split across three values: `input_tokens`, `cache_read_input_tokens`, and `cache_creation_input_tokens`. All three count toward the context window, the text Claude can reference when generating a response. Cached content still takes up space there.

The gauge should add the three together:

```
total input = input_tokens
            + cache_read_input_tokens
            + cache_creation_input_tokens
```

The output Claude generates for the turn counts toward the window too, so the room left after that sum has to hold the reply.